Tomasz reviews third-party tools for his robotics team. His habit is to install an add-on on a spare laptop and watch what happens, which is slow and still means executing unknown code.

For a Claude Code mod, a plugin whose event handlers run inside Claude Code with the user's permissions, he can get a list of its behavior without running it. He first obtains the plugin's files, for example by cloning its repository, and then points the validator at the directory from his shell:

```bash
claude plugin validate ./some-mod
```

Two lines of the output matter. The `hooks:` line names the events the mod handles. The `calls:` line names what the mod asks Claude Code to do, such as reading a file or making a network request. Tomasz can read both before deciding to install.